Weak portfolio results are meant to come ahead of other material in a client review prep document, a document designed to be read in 10 minutes before the meeting. Burying underperformance lower down is expressly ruled out. The instruction to put it first is given to Claude by `/pre-meeting`, the meeting preparation skill that Anthropic publishes as part of the Claude for Financial Advisors plugin.